Will connecting Draup to Claude alter anything in a Draup account? According to Draup's marketplace listing, it will not, because the connector only retrieves data and never makes changes there. A second condition governs what can be retrieved: each user's Draup subscription and permissions set their access. This read-only connector is the Draup for Sales plugin, built for B2B sellers researching accounts.